# Questions and Answers: When Zoom Says a Meeting Cannot Be Found

*Where does troubleshooting start?*

The common-errors reference in the rest-api skill of the partner-built Zoom plugin, found in the GitHub repository anthropics/knowledge-work-plugins, gives a quick diagnostic checklist for any failed Zoom REST API call. Its seven steps run in sequence: the HTTP status code comes first, then the error message, the Zoom error code, authentication, rate limits, a test with Postman, and finally Zoom's status page.

*What does the plugin suggest for "404 Meeting not found" in particular?*

Its common-fixes table names UUID encoding as the thing to check. When a meeting UUID begins with `/`, the fix is to double-encode it before placing it in the URL:

```javascript
const uuid = '/xyzAbC123==';
const encoded = encodeURIComponent(encodeURIComponent(uuid));
fetch(`https://api.zoom.us/v2/meetings/${encoded}`, { headers });
```

*Is encoding the only possible cause?*

No. The same reference also lists a deleted meeting, a meeting that expired 30 days after its last use, and an invalid meetingId, and it applies double-encoding to UUIDs containing `//` as well.

*How can a developer tell whether the application or the API is at fault?*

The sixth step of the checklist covers this. Testing the failing request with Postman separates a problem in the code from a problem in the API.

*What if Zoom itself is having trouble?*

The seventh and last step of the plugin's checklist is a visit to status.zoom.us, the page where Zoom's status can be checked.